**Claude Console new navigation: sidebar sections**

The Claude Console, which serves API accounts, has new navigation, announced in Anthropic's changelog under the title "Claude Console gets new navigation." The sidebar now groups the Console's pages into sections. Messages and Agents are two examples of those sections. Before the change, the sidebar presented the pages as one long scrolling list.